# Decision Guide: Which Use of the Productboard Connector Fits the Job?

The Claude marketplace presents the Productboard connector as a way to analyze customer feedback, develop a product roadmap and automate product ops with Claude. Productboard is the product management platform on the other end of the connection. The listing describes several distinct ways of working, and the right one depends on what you have in hand.

**You have just heard from a customer.**
Share the email or the call notes with Claude. The listing states that Claude records them as feedback, and the stated aim is that Productboard stays current.

**The same chore returns on a regular basis.**
Combine the connector with a scheduled agent, an agent that runs on a schedule. With that pairing, according to the listing, Claude takes over recurring product ops. Creating status updates is one example it names, and flagging stale features is the other.

**You are an engineer about to implement a feature.**
Use the connector in Claude Code. The listing's claim is that engineers there build from the current spec, so that what gets built matches what the team agreed.

| Situation | What to bring | Result the listing describes |
|---|---|---|
| New customer input | An email or call notes | Feedback logged in Productboard |
| Repeating product ops | A scheduled agent | Status updates created, stale features flagged |
| Implementation | Claude Code | A build that follows the current spec |